**Thinking off on Claude Platform: what it is and what it changes**

Thinking is the reasoning that a Claude model does before it answers. On models that allow it, a developer can turn thinking off for a Messages API request, and Claude then responds without reasoning first. The benefit is saved time and tokens on short, routine work, such as labeling a support ticket as billing, bug or feature request. The cost is lower quality on tasks that take several steps.

A response produced with thinking off looks different. Claude begins its answer, or its first tool call, immediately, and the response carries no reasoning blocks. The effort setting stays relevant, because it still applies to the text and to the tool calls that Claude produces.

The switch is the `type` field of the request's `thinking` object, and two values turn thinking off: `"disabled"` and `"between_tools"`. Each model accepts one of the two or neither of them, so the value has to match the model. When either value is set, `thinking` takes no other field. The whole object is `{"type": "disabled"}` or `{"type": "between_tools"}`.

Many Claude models don't allow thinking to be turned off at all. For faster or cheaper responses, lowering effort is the better first move. At lower effort Claude keeps the ability to think when the rare hard request arrives, while a request with thinking off gets no up-front reasoning however difficult it is.